**Q: I'm in IT, handling our Claude Code move from Console to Claude Enterprise. I figured I'd lock logins to our org from the admin console's managed settings and skip MDM. Will that do it?**

It won't cover the first login. The setting you want is `forceLoginOrgUUID`, set to your Enterprise organization UUID, and it should be a standard part of the migration. But server-managed settings (those defined in the admin console) only reach Claude Code after a user signs in, so they can't catch a wrong first login. Deliver the pin as an endpoint-managed file or an MDM policy on the device.

If you use server-managed settings as well, set `forceLoginOrgUUID` there too, because the two delivery channels don't merge.